**Files changed inside a git submodule don't show in Claude Code's `/diff`. Bug?**

That's expected behavior. The `/diff` command shows working-tree changes inside Claude Code, and for the changes it reads from git, it treats a submodule as one entry. That entry is listed only when the commit the submodule points to has changed. Individual file edits inside the submodule aren't listed among those git-derived changes. For example, if three files inside a submodule are modified but the submodule still points to the same commit, the git-based view shows no entry for it. Once the pointer moves to another commit, you see one entry for the whole submodule.